Tomás wraps a forecast service for farm planners and is tired of packing the hourly list inside a pointless container object. He wants to send the list directly, yet some customers still run older apps.

Model Context Protocol (MCP) proposal SEP-2106 (Final, created 2026-01-06) lets `structuredContent`, the machine-readable field of a tool result, be an array or a primitive. It attaches a requirement: such servers MUST also emit a `TextContent` block containing the serialized JSON. Clients that do not understand non-object `structuredContent` can then fall back to the text.

```json
{
  "content": [
    {
      "type": "text",
      "text": "[{\"hour\":\"09:00\",\"temp\":68,\"conditions\":\"sunny\"}]"
    }
  ],
  "structuredContent": [
    { "hour": "09:00", "temp": 68, "conditions": "sunny" }
  ]
}
```

The same rule covers a tool whose result is a single number, string, boolean or `null`.